**When a specific entity is absorbed by a broader one**

Overlapping descriptions can lead an entity resolver to treat a single mission and its parent program as the same thing, so "Gemini 12" may end up as an alias of "Project Gemini". The graph then loses precision, which differs from the loss of nodes caused by names that get dropped from all clusters. The Claude Cookbook knowledge graph guide advises spot-checking the clusters from `claude-sonnet-5-5` for both problems; in its Apollo example run, the two Gemini entities stayed separate. The name for this error is over-merging.